Sailing times for an island ferry line change with the weather and are kept in the operator's timetable software. A trip-advice agent needs the current times, and the developer wonders how to hand them over.

A custom tool in Claude Managed Agents (beta) fits, because such a tool runs in your own system. The session emits `agent.custom_tool_use` with the tool's name, input, and `evaluated_permission`. If the call is allowed, run the lookup and return a `user.custom_tool_result`. This Python SDK example uses your own `call_tool` function:

```python
client.beta.sessions.events.send(
    session.id,
    events=[{
        "type": "user.custom_tool_result",
        "custom_tool_use_id": event.id,
        "content": [{"type": "text", "text": call_tool(event.name, event.input)}],
    }],
)
```

Watch the parameter name. A result uses `custom_tool_use_id` (`customToolUseId` in Java, `customToolUseID` in PHP, `CustomToolUseID` in C# and Go). An approval, sent as `user.tool_confirmation`, uses `tool_use_id` instead. Both parameters take the tool call's event ID.